Twice this month, Leila cleared her inbox in a hurry and filed away a message from her bakery's flour supplier without noticing. She would like a quiet heads-up whenever mail from that one company leaves the inbox.

In the email-agent demo (anthropics/claude-agent-sdk-demos), the `email_archived` event is triggered when an email is archived. A listener, which is a TypeScript file exporting a `config` and an async `handler`, receives the `Email` object and a `ListenerContext` for this event. The `track_archived` example logs important archived mail with a low-priority notification, and only when `email.from` includes "important-sender.com":

```typescript
export const config: ListenerConfig = {
  id: "track_archived",
  name: "Track Archived Emails",
  enabled: true,
  event: "email_archived"
};

export async function handler(email: Email, context: ListenerContext): Promise<void> {
  if (!email.from.includes("important-sender.com")) return;

  await context.notify(`Archived important email: ${email.subject}`, {
    priority: "low"
  });
}
```

Putting the supplier's domain in that check adapts it for Leila. Archived mail from anyone else produces no notification.